A marketing operations analyst has been asked to explain to her team how their scattered brand files get turned into one ranked list. She needs the exact arithmetic.

The discover-brand skill in Tribe AI's Brand Voice plugin for Claude Cowork scores each discovered document in two steps. First it combines five factor scores with fixed weights:

```
final_score = (recency × 0.30) + (explicitness × 0.25) + (authority × 0.20)
            + (specificity × 0.15) + (consistency × 0.10)
```

Then it multiplies the result by the trust weight of the document's category, such as AUTHORITATIVE for official brand documentation or CONVERSATIONAL for call transcripts:

```
ranked_score = final_score × category_trust_weight
```

Recency counts most, at 30%, and cross-source consistency least, at 10%. Because the category weight multiplies the whole sum, two documents with identical factor scores can end up ranked far apart when they fall into different categories.